A general counsel reviewing a draft confirms that every citation points to a real document and a real passage, and asks whether that ends the checking. According to the brief-section-drafter skill in Anthropic's claude-for-legal repository (litigation-legal plugin), it does not. The skill names a failure mode it calls the "misgrounded citation": the cite exists, the passage exists, but the passage doesn't support the proposition as stated. A sentence that makes three claims and cites a page backing only one of them is an example. The skill says that a cite supporting part of a claim is how a tribunal catches a lawyer stretching, and it calls this the single most common way a lawyer's credibility erodes in front of a court. The general counsel's remaining check is whether each passage supports the full statement attached to it.